**Q: First time using Claude from code. What's the smallest TypeScript or JavaScript example that sends a prompt and prints what comes back?**

With the Anthropic SDK for TypeScript (`@anthropic-ai/sdk`), await `client.messages.create` and log `message.content`:

```js
import Anthropic from '@anthropic-ai/sdk';

const client = new Anthropic({
  apiKey: process.env['ANTHROPIC_API_KEY'],
});

const message = await client.messages.create({
  max_tokens: 1024,
  messages: [{ role: 'user', content: 'Hello, Claude' }],
  model: 'claude-opus-5-6',
});

console.log(message.content);
```

The request carries three fields. `model` picks the model, `claude-opus-5-6` in this case. `messages` is an array, here holding one entry with the role `'user'` and your prompt as its `content`. `max_tokens` is set to 1024. The call is asynchronous, hence the `await`, and the reply sits on the `content` property of the returned `message`. Set the `ANTHROPIC_API_KEY` environment variable before running it.